**Decision guide: which Claude usage does the Compliance API cover?**

The Claude Compliance API has two kinds of surface. Its content endpoints (chats, files, projects, project attachments, and local and remote session transcripts) serve Claude Enterprise data only. Its Activity Feed is broader and surfaces administrative and resource events organization-wide. Local sessions run on users' machines, and remote sessions run in the cloud.

Use these questions to decide whether the content you want is retrievable.

**Did the prompts go through Claude Console, or through the Claude API with an API key?** Prompt text and model responses from those workloads are not included. One exception exists: a flagged message that the Safety Cases API returns.

**Is it Claude Code usage?** Check how it was authenticated and where it ran.

| Claude Code usage | In the Compliance API? |
| --- | --- |
| Authenticated with a Claude Console Developer API key | No |
| Run through any cloud platform | No |
| Claude Code cloud session (runs on cloud infrastructure instead of the user's machine) | Only when it belongs to a project in the new projects experience, through the remote session endpoints |

**Is it a local session?** Three exclusions apply:

- On-device activity that is never sent to Anthropic is absent. A local file that Claude did not read is an example.
- Local sessions for which zero data retention is in effect are not included.
- In organizations with HIPAA readiness enabled, local sessions from products other than Cowork and Claude Code are not included.

An organization-wide event in the Activity Feed doesn't change these content limits.